**Do I need to re-check whether an MCP server is modern or legacy on every request?**

No. In Model Context Protocol (MCP) revision `2026-07-28`, the era belongs to the server and not to any single request. A modern server uses per-request metadata, and a legacy server uses an `initialize` handshake. Once your client has determined which one it is dealing with, it SHOULD cache the answer: for the lifetime of the server process on stdio, or for the lifetime of the origin on HTTP. The client MAY also persist the result across restarts of the same server configuration. If the cached assumption fails later on, the client probes again to determine the era afresh.